During finals, a student named Wen filed a notice on time but never updated the clinic's records. Days later the date is still showing up at the top of reports, and Wen asks whether it will clear by itself eventually.

It will not. Under the /deadlines skill of the legal-clinic plugin (anthropics/claude-for-legal), any deadline that passes its due date without being marked complete moves to this state:

```yaml
status: overdue
```

An overdue deadline appears in every report until someone explicitly resolves it, and overdue deadlines do not auto-close. The skill is built this way because the supervising attorney is on the hook for a missed deadline, so overdue items stay visible. Since the notice really was filed, Wen resolves it with `/deadlines --complete [id]`.